**Q: Our company keeps its reporting in Sisense. Is there any way to just ask Claude about those numbers instead of digging through reports?**

Yes. Sisense MCP, a connector listed in the Claude marketplace, links Claude to an organization's Sisense analytics. You type a question about governed company data in plain language, and the answer is grounded in the data models that your data team maintains. According to Sisense's listing, there is no query language to write and no need to hunt through dashboards for the right figure. The listing sums up the purpose as "Ask your Sisense natural language questions, get visuals and insights."